**Questions and answers on call order in the web Zoom Video SDK**

These answers describe the Session Join Pattern, an example in the partner-built Zoom plugin for Claude in Anthropic's knowledge-work-plugins repository.

*What is the order of calls?*
There are six steps. The app creates a client with `ZoomVideo.createClient()`, initializes it with `client.init()` and enters the session with `client.join()`. It then fetches the media stream with `client.getMediaStream()`, sets up event listeners and calls `client.getCurrentUserInfo()` to learn who the current user is.

*Can the stream be fetched before joining?*
No. The comment on that step reads "ONLY AFTER JOIN!"

*How often is the SDK initialized?*
Once. The example also describes the client from `ZoomVideo.createClient()` as a singleton, that is, a single shared instance.

*Where does a browser check fit?*
It is optional and comes between creating the client and calling `init`. `ZoomVideo.checkSystemRequirements()` returns `video` and `audio` flags, and if either one is false the example throws an error with the message "Browser not compatible".

*What happens when the join step fails?*
The error goes to a handler that inspects the wording of `error.reason` or `error.message`. Finding "signature", it reports an invalid signature and advises regenerating the JWT, the server-issued token. "Session" is read as a session that was not found, possibly because the host has not started it. "password" indicates an invalid password, and "Permission" is a prompt to check access to the camera or microphone. The error is then thrown again to the caller.